Job, inputs, output: a lead agent in Claude Managed Agents (beta) needs these three details to brief a specialist in a multiagent session. For a concurrency reviewer, the inputs are the changed file paths and the invariants that must hold, the output is findings with file:line evidence, and an added note says several can be spawned on the same change for independent reviews. All of this belongs in the specialist's `description`. A test writer's, as passed to the Python SDK's `client.beta.agents.create`, follows the same order:

```python
description="Writes and runs tests. Give it the module path, the behavior to pin down, and the test command; it adds test files, runs them, and reports results with output."
```